# Questions new operators ask about web access on self-hosted Claude Managed Agents

**Can anyone run Claude Managed Agents on their own server?**
Access has to be requested. Contact your Anthropic account team to ask for self-hosted Claude Managed Agents.

**My agent works, but it never searches the web. Is the install broken?**
Probably not. A self-hosted server ships with both web tools switched off. These are `web_search`, which runs web searches, and `web_fetch`, which reads pages. They stay unavailable until an operator turns them on.

**Who does the searching once the tools are on?**
The server's inference provider. Agents search and read pages through that provider.

**What kind of agent needs these tools?**
Two kinds fit well. One is an agent whose job involves researching a topic or reading current documentation. The other is an agent that had web access on the hosted service and should keep it after moving to your server.

**When are they the wrong choice?**
They are the wrong choice when search queries and URLs must stay under your control. In that case, give agents web access through an MCP server that you run yourself.

**Does reading a page show up on a bill?**
Yes. Every fetch adds one model request, and the inference provider charges for that request. An agent that opens eight pages while answering a question causes eight additional model requests.